**BigQuery path prefixes behind the Agent Proxy**

A path prefix such as `/bigquery/v2/projects/<project>/` checks only the project in the URL. For BigQuery jobs and queries that Claude Code sessions behind the self-hosted Agent Proxy (public beta) run with a Google Cloud service account key, the request body names the tables and buckets that the job reads and writes, and path limits don't check the body. A session's job can read any table or bucket that the service account can read. It can also write to any dataset or bucket that grants the account write access, including one in another organization.